Where does the approval for a paused tool call get handled in Claude Managed Agents (beta)? It belongs in the application's own event loop, the code that reads the session's streamed events. The decision can come from a person or from a rule the developer writes. An unattended run should deny, and allowing every paused call is never appropriate. These pauses can occur when the agent's toolset uses the `auto` permission policy, which C# code selects with `BetaManagedAgentsAutoPolicy`:

```csharp
DefaultConfig = new() { PermissionPolicy = new BetaManagedAgentsAutoPolicy() },
```